A desktop support lead has been asked to put new software on forty lawyers' laptops, a mix of Macs and PCs. Before agreeing, he wants to know how deep into the machine it reaches and whether he must visit every desk.

The software is Claude Cowork, and Anthropic's Claude for legal adoption roadmap describes what it installs. Cowork is a signed desktop application available for macOS and Windows. It runs as a standard user-space application and requires no kernel-level components, so nothing is added to the core of the operating system. Updates arrive through standard auto-update channels. For the rollout itself, IT can deploy and manage Cowork through MDM (mobile device management) and standard endpoint management tools, which means he can use those tools instead of installing it by hand.